"The new machine is only a spare, so it won't see traffic yet." On that assumption, a pest control company's developer gave the second machine just half the routes to Claude's scheduling tools.

The assumption doesn't hold for an MCP (Model Context Protocol) tunnel in Claude Enterprise. When the tunnel has two installs of the tunnel stack, a request can arrive at either one, because any connected tunnel client can receive it.

Two requirements follow. First, every install needs the same routes, so the developer must give the second machine the complete set. Second, every MCP server must accept a request for a session that started through another install. A technician's session might begin through the first machine while its next request comes through the second, and the scheduling server has to handle that request.